From $0.55 to $1.02: that is how far the run cost of Anthropic's issue-triage agent rose, on an earlier Claude model, as its tool catalog grew to 502 entries with all of them loaded. The agent needed only its own two tools, and the rest were real definitions taken from public MCP servers. Cost followed the schema tokens carried by each request. The cause is the attached tool definitions, which the Claude API treats as input on each turn and which reach the hundreds after just a few MCP servers are connected.